**Q: What's `stdio` in the `rmcp` imports? I saw `transport::stdio` in a Rust MCP example and don't know what it's for.**

In `rmcp`, the Model Context Protocol (MCP) SDK for Rust, `stdio` is the transport that uses standard input and output. It is imported from the `transport` module:

```rust
use rmcp::transport::stdio;
```

The MCP weather tutorial uses it with `rmcp` 3.4 and enables the `transport-io` feature alongside `server` and `macros` in `Cargo.toml`. Choosing this transport brings a logging rule with it. A STDIO-based server must never call `println!()` or `print!()`, because writing to stdout corrupts the JSON-RPC messages and breaks the server. Send diagnostic output to stderr instead, for example with `eprintln!`.